When the Anthropic Terraform provider lists memory stores, its `anthropic-beta` header always contains `agent-memory-2026-07-22`, with nothing for you to configure. Values from the provider-level `betas` setting are sent too. If the listing needs further header values beyond those two groups, they go in the optional `betas` argument, a List of String, on the `anthropic_beta_memory_stores` data source.

```hcl
variable "additional_betas" {
  type = list(string)
}

data "anthropic_beta_memory_stores" "with_betas" {
  betas = var.additional_betas
}
```